**Sanity check on two connector fields**

*Tunnel OAuth configuration, Claude Enterprise. I put our `tunnel.anthropic.com` route in Authorization endpoint and worried that the internal Issuer was the mistake. Which is wrong?*

You have it backward. **Tunnel OAuth configuration**, the connector setting that holds the OAuth URLs for an MCP tunnel, doesn't allow **Authorization endpoint** under `tunnel.anthropic.com`. Enter the `https://` sign-in URL with the host and port that members' browsers use, either public or on your corporate network, such as `https://sso.example.corp/authorize`.

An internal **Issuer** is fine. Use the `https://` issuer identifier from the authorization server's metadata and tokens, for example `https://sso.example.corp:8443`. Claude validates with that value and doesn't connect to it.

Correct this before the Owner adds the connector, because the values are fixed afterward.